A story editor reading automated notes on a dry comedy notices that they treat a sarcastic exchange as sincere and never mention why the lead character really leaves town. Misses of this kind are what Jumpcut reported fixing in ScriptSense, its screenplay analysis product. According to Anthropic's case study, in which Jumpcut uses Claude 3 Opus, the company observed a dramatic increase after integrating Claude in both the quality of generated script coverage (the written analysis of a screenplay) and reported user satisfaction. The coverage started to capture nuances in complex screenplays that had previously been missed. The case study gives two examples: certain types of humor, and implied character motivations.